`ant apply`, the `ant` CLI command that provisions the agent and environment for the copilot-kit-ag-ui quickstart in anthropics/claude-quickstarts, authenticates in one of two ways. It needs either a login made with `ant auth login` or an `ANTHROPIC_API_KEY` exported in the shell. The command does not read a `.env` file, so a key stored only there is not available to it.